**Can an Opus model back up a Sonnet request?**

No Opus model can be listed in `fallbacks` or redeem fallback credit when the refused request went to Claude Sonnet 5.6 or Claude Sonnet 5.5, because their permitted targets are all Sonnet models. From the newer version, a request may go to `claude-sonnet-5-5` or to `claude-sonnet-5`. From Claude Sonnet 5.5, the sole permitted fallback model on Claude Platform is `claude-sonnet-5`. A retry without a credit token isn't bound by these lists.